**Required fields of `computer_20241022`**

`computer_20241022` is a version of the computer use tool in the Claude API beta Messages endpoint (POST `/v1/messages`). Its definition has four required fields: `type` set to `"computer_20241022"`, `name` set to `"computer"`, `display_width_px` and `display_height_px`. The last two are numbers stating the display's width and height in pixels, and neither may be lower than 1.

```json
{
  "type": "computer_20241022",
  "name": "computer",
  "display_width_px": 1024,
  "display_height_px": 768
}
```